The mid-conversation system message feature lets a developer add a system instruction after a conversation with Claude has begun. Two things remain as they were. The top-level system prompt is not changed, and neither is the cached prefix that comes before the new message, that is, the earlier prompt content stored by prompt caching for reuse. The feature belongs to Claude Platform.